**Fetching a file from the command line with an Anthropic API key**

With an API key and a File's ID in shell variables, a file's content can be pulled from `api.anthropic.com` in a terminal. Authentication goes in an `Authorization` header that reads `Bearer` followed by the key, and a second header sets the version to `2026-10-21`.

```bash
curl https://api.anthropic.com/v1/files/$FILE_ID/content \
    -H 'anthropic-version: 2026-10-21' \
    -H "Authorization: Bearer $ANTHROPIC_API_KEY"
```

That command issues a GET request to the Claude API's Download File endpoint, part of the beta Files API.